**Q: I assumed any API key could pull per-project chat analytics. A teammate says that's wrong. What do we actually need?**

Your teammate is right. Get Chat Project Usage (`GET /v1/organizations/analytics/apps/chat/projects`), the Claude API endpoint that reports activity per chat project, has two requirements. The first concerns the plan: the endpoint is offered to organizations on Claude Enterprise. The second concerns the key: it has to carry the `read:analytics` scope, so a key without that scope does not qualify. The `anthropic-version` header is optional on this endpoint, so you can include it or leave it off.